Graham owns a garden tools shop and suspects that some items eat his ad budget without ever producing a sale. He wants them identified, but he does not want anything changed in his accounts before he has looked at it.

The Windsor.ai for Shopping Feeds plugin for Claude has a command that matches both wishes:

```
/wasted-product-spend
```

It finds products in Google Ads, Microsoft Ads and Meta Ads catalog ads that spend without converting. It also offers fixes, and the plugin's listing describes them as "fixes that run after you approve them."

Graham runs the command, reads which products are spending with no conversions across the three ad platforms, and reviews the proposed fixes. A fix runs only once he has approved it.